**Q: Reading the Claude Code managed settings configuration in the Anthropic TypeScript SDK: which ID do I pass?**

You pass none. The beta resource `client.beta.organization.claudeCode.managedSettings.configuration` has two methods, and neither takes an ID argument. `retrieve` reads the configuration with GET /v1/organizations/claude_code/managed_settings/configuration, and `update` changes it with a POST to that same path. Each accepts only a params object and returns `BetaClaudeCodeManagedSettingsConfiguration`.

```ts
const { configuration } = client.beta.organization.claudeCode.managedSettings;

const current = await configuration.retrieve({ ...params });
const updated = await configuration.update({ ...params });
```

In this example `client` is your SDK client and `params` stands for the request parameters of each call.